Skipping a session because its timestamp matches the previous run is a shortcut that fails for one product. New messages can arrive in a Claude Duet session with no change to the timestamp, so a Claude Enterprise export has to fetch that transcript again periodically. Claude Duet sessions come from the Compliance API remote session endpoints, in beta, and the field that cannot be relied on is `updated_at`.